**Timeline: Runway Agent and Runway Ads**

These milestones come from Anthropic's case study on Runway, the generative media company whose agent products use Claude for reasoning.

**June.** Runway Agent launches. Its aim is to let anyone with an idea for a commercial, display ad or music video reach professional quality. Claude reads the brief and plans the piece, while Runway's skills, which hold its artists' practices for each type of output, direct the decisions made along the way.

**Since July.** The share of Agent video sessions that end as a finished, multi-shot piece has risen by about 20%.

**The four weeks after Claude Sonnet 5.5 became the default reasoning layer.** Weekly Runway Agent tasks grew about 23% with no change in the number of people, and costs went down.

**The turn to advertising.** Ads became one of the agent's biggest uses faster than Runway expected. They wear out quickly, so brands need more new ones to test than most teams can produce. Performance data also sat in ad tools while the creative was made somewhere else.

**September.** Runway Ads enters beta. It is the same agent, connected to a brand's Meta, Google, TikTok and LinkedIn accounts.

**October.** Runway Ads becomes generally available.

**At the time of the case study.** Runway uses Runway Ads for its own marketing and produces about 900 ads a week, up from 77, or roughly 12x. According to Runway, return on ad spend has doubled, conversion is 34% higher and cost per subscriber is 41% lower. The company attributes more than $100M in additional annual recurring revenue directly to its performance marketing.